`ANTHROPIC_AUTH_TOKEN` is the environment variable through which the Anthropic SDKs and the `ant` CLI pick up an `org:admin` OAuth token for the Admin API. For an interactive login stored in a profile named `admin`, fill it from `ant auth print-credentials`. Clear `ANTHROPIC_BASE_URL` beforehand, or any proxy or gateway named there will be sent the admin token. The token is short-lived: when a call returns 401, run the export line again.

```bash
unset ANTHROPIC_BASE_URL
export ANTHROPIC_AUTH_TOKEN=$(ant auth print-credentials --profile admin --access-token)
```